**How to run the Claude Code GitHub Action on Amazon Bedrock**

The Claude Code GitHub Action (`anthropics/claude-code-action`) calls the Claude API by default. To send inference through Amazon Bedrock instead, the workflow signs in to AWS with an OpenID Connect (OIDC) token from GitHub, so no long-lived AWS credential is stored in the repository. These steps assume that you already have an IAM role that trusts GitHub's OIDC token and that Claude model access is granted in Bedrock.

1. Add a repository secret named `AWS_ROLE_TO_ASSUME` and set it to the ARN of that IAM role.

2. Create a workflow file such as `.github/workflows/claude.yml` and declare its permissions. GitHub issues the OIDC token only when `id-token: write` is present, and AWS exchanges that token for credentials.

```yaml
permissions:
  contents: write
  pull-requests: write
  issues: write
  id-token: write
```

3. Add the AWS sign-in step, followed by the Claude step.

```yaml
- name: Configure AWS Credentials (OIDC)
  uses: aws-actions/configure-aws-credentials@v4
  with:
    role-to-assume: ${{ secrets.AWS_ROLE_TO_ASSUME }}
    aws-region: us-west-2

- uses: anthropics/claude-code-action@v1
  with:
    github_token: ${{ steps.app-token.outputs.token }}
    use_bedrock: "true"
    claude_args: '--model us.anthropic.claude-sonnet-4-6'
```

The `github_token` line reads the output of an earlier step with `id: app-token`, which generates a token for a custom GitHub App.

4. Change `us-west-2` to your own region. The credentials step exports the value as `AWS_REGION`, which stays available for the rest of the job.

5. Check the start of the model ID. Bedrock model IDs carry a cross-region inference profile prefix, which is `us.` in `us.anthropic.claude-sonnet-4-6`. Pick the prefix of the region group where you granted model access.